**We're on a seat-based Claude Enterprise plan. My understanding is that the Analytics API's cost data won't show our full spend. Correct?**

That's correct. For seat-based plans, the cost data in the Claude Enterprise Analytics API covers extra usage only, so the figures it returns are limited to that portion of spend. Anthropic's May 7, 2026 announcement describes the usage and cost endpoints (`user_usage_report`, `user_cost_report`, `usage_report` and `cost_report`) as being in beta for Claude Enterprise organizations on consumption plans. The plan type therefore matters when reading the numbers, because the extra-usage limit is stated for seat-based plans specifically.